**Connected** shows next to the Google Cloud KMS key, yet the admin of a sheet-music practice app selects her workspace in the Claude Console and finds nowhere to choose that key. Her organization has legacy zero data retention (Legacy ZDR).

For customer-managed encryption keys (CMEK) on Claude Platform, an organization with Legacy ZDR has extra steps on the Data retention page. After selecting the workspace from the dropdown menu at the top, she selects **Standard data retention**, which makes **Encryption key** appear. She picks the key there and clicks **Save**, then clicks **Accept** on the data retention terms. Attaching also involves confirming that she has read the CMEK documentation.

She should be sure of the key beforehand. Attaching can't be undone, the key can't be removed from the workspace or replaced, and Anthropic can't recover the protected data if the key is deleted.